**Can a Claude Code task keep going after I shut my laptop?**

*I want to kick off a long job and go home. And does it have to run on Anthropic's servers? Our platform team likes to run things themselves.*

Use a cloud session. Because it executes on cloud infrastructure and not on your own machine, a Claude Code cloud session continues after the laptop lid is closed. By default Anthropic manages that infrastructure, but it isn't the only choice: a cloud session can also run in a self-hosted environment that your organization operates. Either way the work happens off your laptop, and that is what lets it continue once you leave.